**The Models API as a fallback lookup: what it covers**

The Models API tells you which models a Claude model permits as fallbacks after a refusal, in `beta_model_info.allowed_fallback_models` on `beta/models`. It doesn't publish the routing that `fallbacks: "default"` follows. The lookup works on the Claude API, Claude Platform on AWS and Claude Models on Google Cloud (Anthropic managed). The request has to send a `server-side-fallback` beta; when a `fallback-credit` beta is the only one sent, the field is left out of the response.